**Practice problem: two sources of lost reasoning**

*Setup.* A tutoring app on the Claude API uses Claude Mythos 5.2, a model with preserved thinking, meaning that a replayed `thinking` block must match the history it was produced from. For long sessions the app summarizes old turns and keeps the newest eight verbatim. It sometimes moves a session to a model that cannot read the earlier thinking. An eval replay with `drop_block`, the field value that discards mismatched blocks, returns both `prefix_binding_mismatch` and `model_binding_mismatch` entries.

*Questions.* (a) Why does the summarizer cause breaks? (b) Which entries measure the migration? (c) Is the model switch a defect? (d) Must the summarizer be rewritten?

*Solution.*

(a) This is keep-tail compaction. The eight retained turns were reasoned out with the whole history present, and they now follow a summary. Summarizing in the background and swapping the result in later would not help, since every turn produced above the swap point fails too. Lacking the `compact-2026-09-04` beta, there is no append-only client-side version of either.

(b) Only `prefix_binding_mismatch`. The other entries come from a second check that shares the response, so they get a separate count and are stated in the report as reasoning lost.

(c) No. Those entries are expected and unbilled, and they have not produced a 400 in any test to date.

(d) Not necessarily. The team can keep the scheme and either remove thinking from the retained turns in a deterministic, recorded strip or send `drop_block`. The strip is explicit and `drop_block` is a single field, but both forfeit the same reasoning. Full credit requires measuring the cost of the kept scheme and recording the decision.